Prompts sent to Claude and the outputs it returns can stay inside a customer's own environment when all inference happens on AI infrastructure located in that customer's data center. Anthropic offers this through a setup in which Amazon Bedrock serves Claude from within an AWS-operated AI Factory on the customer's premises. The offering is named Claude via AWS AI Factories.